**The Quick setup toggle**

The Quick setup toggle controls whether Claude Code's `/web-setup` command is available on Team and Enterprise plans. It is off until an Owner turns it on, so on those plans the command is hidden by default. `/web-setup` connects GitHub for cloud sessions from the Claude Code CLI. While the toggle is off, connect GitHub from the browser instead.